One shared helper continues interrupted replies for every job in a patent-search service. Most jobs resume cleanly, but the handful enrolled in a newer beta for resuming messages sometimes get a 400 when they try.

Those jobs combine the advisor tool (beta header `advisor-tool-2026-03-01`), where an executor model consults a stronger advisor model mid-generation, with Resumable Messages, which is also in beta. The ordinary way to continue after `stop_reason: "pause_turn"` is to append the assistant message unchanged and resend the request with the same tool. Once a request enables Resumable Messages, the paused response is continued with its resumption token. A continuation that enables Resumable Messages and carries no token can return a 400 error. The helper therefore needs two branches: pass the token for jobs with Resumable Messages enabled, and use the plain resend for the rest.